**Irregular conversation shapes that are valid in Inference hooks**

Back-to-back turns from the same role, tool output attributed to the user, and several results for one tool call are all legitimate in requests to an Inference hooks server (Claude Enterprise only). The first happens when every block of a turn was excluded and the turn was dropped. The second follows the content model of the public Messages API. The third comes from async tools, where an immediate answer and later output share one `tool_use_id`. Read `role` and each block's `type` in `messages` instead of inferring them.